# Worked example: a model switch during an auto-mode session (TypeScript)

A developer runs an agent with the TypeScript Claude Agent SDK on Claude Code v2.1.299 or later, the versions on which the mode change below takes place. The session begins in auto mode (`auto`) on a model that this permission mode supports.

**Step 1: the switch.** The application calls `setModel()` and selects a model that auto mode can't run with. The session leaves auto mode for `default` mode.

**Step 2: the notice.** A `system` message arrives. Its subtype is `status`, and its `permissionMode` value is `"default"`. The TypeScript SDK gives this message the type `SDKStatusMessage`.

**Step 3: the next tool call.** Claude requests a shell command that needs approval, and none of the application's allow rules match it. The request goes to `canUseTool`, the callback that the application provides for calls awaiting approval. Every later call that needs approval and lacks a matching allow rule takes the same route.

**Step 4: switching back.** The developer calls `setModel()` again and picks the original, supported model. The permission mode is still `default` at this point, because returning to a supported model doesn't re-enable auto mode on its own. Calls that need approval keep landing in `canUseTool`.

**Step 5: restoring the mode.** With the supported model in place, the application calls `setPermissionMode("auto")`, and the session is in auto mode again. A Python application makes the same final move with `set_permission_mode("auto")`, also after the model has been switched to a supported one.